# Three places to read usage in Managed Agents, compared

Spend data for Claude Managed Agents (beta, header `managed-agents-2026-04-01`) is exposed on the session object, on thread retrieval responses and in the `session.usage` event. In all three, `list_cost` is consumption priced at public list rates and `active_seconds` is running time.

| | Session object | Thread retrieval | `session.usage` event |
|---|---|---|---|
| Scope | Whole session | One thread | Whole session, as a cumulative snapshot |
| `list_cost` | The consumed list cost | Priced for that thread, without the session's running-time cost | The tracked list cost |
| `active_seconds` | Concurrent overlap counted once | That thread's own figure | The session's figure |

The session object suits a comparison against the cap, since it holds both `budget` and `usage.list_cost`. Java and PHP name the latter `usage.listCost`, while C# and Go name it `Usage.ListCost`. A session paused with `budget_reached` shows a list cost equal to `max_list_cost` or a fraction higher, because the request that crossed the cap finished before the pause.

The same object's `usage.active_seconds` (`usage.activeSeconds` in Java and PHP, `Usage.ActiveSeconds` in C# and Go) is the time on which the runtime cost is priced.

Thread figures show the cost priced for each thread. They are rounded independently and leave out running-time cost, so adding them does not reproduce the session's `list_cost` exactly. Enforcement looks at the session figure.

The event adds detail beyond cost and time: token totals, the `server_tool_use` counts `web_search_requests` and `web_fetch_requests`, and the session's `budget` if the session has one.